# Troubleshooting: an older Anthropic PHP SDK lacks a model or feature

**Symptom.** A PHP project using the Anthropic PHP SDK (anthropic-sdk-php) shows no support for a Claude model or capability that the developer expects to find.

**First check.** Compare the installed SDK version with the release that added the item. The cases below cover versions 0.4.0 through 0.12.0.

*Claude Opus 4.5 or Claude Sonnet 4.5 is missing.* Both were added in 0.4.0 on 2025-11-24. The same version is the origin of support for Effort, advanced tool use features, autocompaction, Computer Use v5, Agent Skills, context management (clearing thinking included), documents in tool results and the `web_fetch_20250910` tool.

*Claude Opus 4.6 or claude-sonnet-4-6 is missing.* These came with 0.6.0 on 2026-02-19. Adaptive thinking, speed mode and top-level cache control, also called automatic caching, date from that release too.

*claude-mythos-preview is missing.* Support for this model was added in 0.10.0, released on 2026-04-07, which also covered the Vertex US multi-region endpoint.

*Nothing for Claude Managed Agents can be found.* The SDK gained Managed Agents support in 0.12.0 on 2026-04-08.

**Fix.** Upgrade to at least the release named for the missing item. A project below 0.5.0 should expect breaking changes on the way up.

**After upgrading.** Two smaller additions in 0.6.0 can explain differences noticed after crossing that version. The SDK began to warn when thinking is enabled for certain models, so such a warning may be new to the project. It also adopted a getenv helper that is aware of `$_ENV`.